**I'm new to the Zoom Video SDK for macOS and the framework exposes a huge list of symbols. Can I assume every one of them is relevant to my app?**

No. The macOS Video SDK versioning reference in the partner-built Zoom plugin for Claude (anthropics/knowledge-work-plugins repository) warns that large framework bundles may include unrelated symbols. Symbols are the named items, such as classes and functions, that a framework contains, so finding a name in the bundle doesn't show that it relates to what you are building. The reference's advice is to "keep your surface area minimal", which means limiting how much of the framework your app touches. It files this warning under "Contradictions or drift to watch", and it says such bundles may include unrelated symbols, without naming particular ones.